**One request shape for standard and custom HubSpot objects**

A custom HubSpot object, identified as `p_<name>` or `2-<n>`, is created, read, updated and deleted with the same request shape as a built-in one. The built-in types sharing that shape are `carts`, `orders`, `goals`, `leads`, `feedback_submissions`, `communications`, `tasks`, `notes`, `meetings`, `emails`, `calls`, `quotes`, `line_items`, `products`, `tickets`, `deals`, `companies` and `contacts`. The type goes into the `{type}` slot of the v3 object CRUD path `/crm/v3/objects/{type}`, as the hubspot plugin's hubspot-api skill in Anthropic's claude-tag-plugins repository documents.

```
POST /crm/v3/objects/{type}
```